The `auto` permission policy in Claude Managed Agents (beta), which has the server evaluate each tool call, treats two inputs as your instruction: text in `user.message` events and the description in a `user.define_outcome` event. End-user text that you relay in them is included. `auto` can also read earlier tool results, and text in a result can influence how the server evaluates a later call. If relayed text or tool-result text should not be enough to run a tool, set that tool to `always_ask`.